**Sampling parameters return a 400 on Messages API version 2026-10-21**

*I've always set `temperature` on my Claude calls as a best practice. After moving to API version `2026-10-21`, requests fail with a 400. Would another model fix it?*

Switching models won't help. Starting with API version `2026-10-21`, a Messages API request that sends `temperature`, `top_p` or `top_k` returns a 400 error on every model, and one of the three is enough to trigger it. Omit them all and steer Claude through prompting. This Python request puts the guidance in the message:

```python
message = anthropic.Anthropic().messages.create(
    model="claude-opus-5-6",
    max_tokens=1024,
    messages=[{"role": "user", "content": "Describe LLMs in plain, literal terms."}],
)
```